The ToolUniverse integration, a desktop extension in the Claude Desktop App, supports literature and evidence synthesis. Its workflow covers multi-database searches of PubMed, Europe PMC and bioRxiv, automated paper summarization with key finding extraction, citation network analysis using Semantic Scholar, trend identification through temporal analysis, and cross-referencing with clinical trial data from ClinicalTrials.gov. One sample prompt for Claude is:

```
Search PubMed and Europe PMC for recent CRISPR off-target detection methods, extract key experimental settings and reported failure modes, and produce a structured comparison table with citations.
```